An aquarium's feeding-schedule agent was prototyped on the Claude API in Python, where beta names go in the `betas` list of `client.beta.messages.create`. Production traffic will go through Amazon Bedrock's `bedrock-runtime`, and keepers still expect short notes during long jobs.

Those notes are progress updates: `thinking` blocks with text, returned when `display` is `"updates"`. On `bedrock-runtime`, the beta name belongs in the request body, inside the `anthropic_beta` array:

```json
{
  "anthropic_beta": ["thinking-display-updates-2026-08-18"],
  "thinking": {"type": "adaptive", "display": "updates"}
}
```

The snippet shows only those two fields of the body. The feature is beta on `bedrock-runtime` and on every other platform that offers it: the Claude API, Amazon Bedrock, Claude Platform on AWS, Microsoft Foundry, and Claude Models on Google Cloud in both the Anthropic managed and Google managed forms.